A front-end developer on loan to a research group has built a dashboard in React with Vite. It works on her laptop, and now she has to publish it on the group's Domino platform, where traffic passes through an intermediary before it reaches her app. She is unsure which settings must change.

The domino-apps component of the Domino Data Lab plugin for Claude covers deploying web applications to Domino Data Lab. According to its marketplace listing, it has expertise in React apps (Vite) behind Domino's reverse proxy, which is the intermediary in her case. Its topics include `app.sh` configuration, port configuration, base path handling for SPAs (single-page applications), and CI/CD. Those topics give her the areas to work through. The plugin is added through "Add to Claude" at claude.com/marketplace/plugins/dominodatalab.